Food-truck owners use a menu-copy app whose developer blocks out maintenance weeks a year ahead. She wants every supported Claude Sonnet option in order of how soon it could go away on the Claude API.

Four Claude Sonnet models are Active, which means fully supported and recommended for use. From earliest to latest, their tentative retirement dates are not sooner than:

1. February 17, 2027 for `claude-sonnet-4-6`
2. June 30, 2027 for `claude-sonnet-5`
3. September 28, 2027 for `claude-sonnet-5-5`
4. December 21, 2027 for `claude-sonnet-5-6`

If the app runs on `claude-sonnet-4-6`, a testing week belongs well before February 17, 2027, while `claude-sonnet-5-6` has the latest date. These are tentative earliest dates for Anthropic-operated platforms, so she should recheck Anthropic's model deprecations page regularly. Partner-operated platforms such as Amazon Bedrock set their own schedules.